Campers booking a site want to know the fire and pet rules, and the booking company wants each answer traceable to a park notice. Its developer sends two retrieved notices per question and is hunting through the top-level request options for a switch that turns references on.

In the Anthropic Go SDK, that switch sits on the individual search result block. A `search_result` block is how the Claude API receives text you retrieved yourself. Its `Citations` field takes an `anthropic.CitationsConfigParam`, and the `Enabled` field is filled with the `anthropic.Bool` helper. With two notices, the developer sets the config on each block:

```go
msg := anthropic.NewUserMessage(
    anthropic.ContentBlockParamUnion{OfSearchResult: &anthropic.SearchResultBlockParam{
        Source:    "https://camp.example.com/fires",
        Title:     "Campfires",
        Content:   []anthropic.TextBlockParam{{Text: "Fires are allowed only in metal rings."}},
        Citations: anthropic.CitationsConfigParam{Enabled: anthropic.Bool(true)},
    }},
    anthropic.ContentBlockParamUnion{OfSearchResult: &anthropic.SearchResultBlockParam{
        Source:    "https://camp.example.com/pets",
        Title:     "Pets",
        Content:   []anthropic.TextBlockParam{{Text: "Dogs stay on a leash."}},
        Citations: anthropic.CitationsConfigParam{Enabled: anthropic.Bool(true)},
    }},
    anthropic.NewTextBlock("Can I bring my dog and light a fire?"),
)
```

The message goes to `client.Messages.New` with `Model: "claude-opus-5-6"`, and cited text returns on each `TextBlock`'s `Citations`.